`work.state` holds the state of the work item returned by a stop call in self-hosted Claude Managed Agents (beta). In the Python SDK example below, the work ID is the positional argument and `environment_id` is a keyword argument. Set `ANTHROPIC_WORK_ID` yourself before running it, since operations tooling doesn't receive it automatically.

```python
import os

import anthropic

client = anthropic.Anthropic()

work = client.beta.environments.work.stop(
    os.environ["ANTHROPIC_WORK_ID"],
    environment_id=os.environ["ANTHROPIC_ENVIRONMENT_ID"],
)
print(work.state)
```